Live callers to a utility company's outage line get answers from Claude Opus 4.8, while a background job on the same model relabels last year's tickets. The relabeling keeps eating the reserved tokens per minute that the company bought for the callers.

That reserve is a Priority Tier commitment on the Claude API, and Messages API requests draw on it by default because `service_tier` defaults to `"auto"`. Sending the background job with `"standard_only"` makes it use only standard tier capacity, which is the default best-effort tier. In the Python SDK:

```python
client = anthropic.Anthropic()

message = client.messages.create(
    model="claude-opus-4-8",
    max_tokens=1024,
    messages=[{"role": "user", "content": "Relabel this ticket: meter reading disputed."}],
    service_tier="standard_only",
)
```

Caller traffic stays on `"auto"`. This applies to organizations with an existing commitment; service tiers are legacy and new commitments cannot be purchased.